The dcf-model skill in Anthropic's financial-services repository reserves its heaviest line, a thick 1.5pt border, for the major sections of a discounted cash flow (DCF) model built in Excel. Those sections are Key Inputs, Projection Assumptions, 5-Year Cash Flow Projection, Terminal Value and Valuation Summary. Every Sensitivity Analysis table also receives its own thick border, so each one is outlined separately.